A user learns that the target claim of a run has been replaced, raised or returned to through a one-line quoted notice, which is also written to state.md. The notice is never sent by itself: text without a tool call would end the session's turn, so it accompanies the next tool call and the run does not stop or wait. It is due on a WAVE or CONCLUDE verdict from ledger.py whenever the accepted plan judge's reply has a sentence beginning "Goal change:". This is the goal-change notice of `/math-proof:siege`, a math-proof plugin skill for Claude Code.